Compensation above $1,000 per 12 months, the de minimis level, triggers the need for a written agreement between an adviser and a promoter who gives a testimonial or endorsement. That promoter also cannot be a "bad actor" under the disqualification provisions. Material conflicts of interest, any cash or non-cash compensation, and the promoter's status as a client/investor or not must be disclosed clearly and prominently. These testimonial and endorsement checks are listed in the SEC compliance checklist of Anthropic's Claude for Financial Advisors plugin, a July 2026 snapshot of the rules.